**My understanding is that the Contentful MCP plugin for Claude only handles entries and can't touch content types. True?**

That's mistaken. The tools listed for the Contentful MCP plugin in the Claude marketplace include several that work on content types. Two act on a whole content type: `create_content_type` and `delete_content_type`. Two more act on a field of a content type: `delete_content_type_field` and `disable_content_type_field`. If you would rather AI clients left content types alone, a space admin can switch those tools off individually in the Contentful Remote MCP App, the app that controls which Contentful tools are exposed.